**Q: I'm writing a community legal skill that ships some statutes and checklists. How do I tell the hub how current they are?**

The legal-builder-hub plugin in Anthropic's claude-for-legal GitHub repository asks you to declare this in your skill's `SKILL.md` frontmatter. The request applies when a skill bundles reference content under `references/`, such as regulations, statutes, procedures, forms, or checklists keyed to current law. Four fields carry the declaration: `last_verified`, `freshness_window`, `freshness_category` and `verified_against`.

```yaml
---
name: my-legal-skill
description: ...
last_verified: 2026-04-15
freshness_window: 6 months
freshness_category: regulatory
verified_against:
  - https://www.ecfr.gov/current/title-16/part-312
---
```

Together the fields record when you last confirmed the bundled references were current, how long that confirmation is good for, what kind of content it covers, and where you checked it.